Consumer conversations on Instagram, Messenger or WhatsApp and business-to-business support through Slack can both be handled by AI agents from one platform. Anthropic's case study describes this split for Chatbase, which uses Claude: the first three are given as examples of its B2C channels, and the Slack integration is the option it provides for B2B customers.